A backend engineer at a mapping company wants to try many approaches to one problem side by side. A single workspace lets her test only one idea at a time, and she would rather state the outcome she needs and let several attempts run separately.

Niteshift, a cloud agent platform powered by Claude, offers multi-agent orchestration, meaning the coordination of several agents on one piece of work. According to Niteshift, the user gives agents a goal to reach, and the agents spin up multiple dev environments themselves. The company names two purposes for those environments. One is scaled experimentation, which fits the engineer's wish to run many attempts. The other is sub-agent delegation, in which an agent hands parts of a task to other agents. In Niteshift's description, her starting step is to define the goal; the agents create the environments they need.